Zoom's webhook retry policy, as described by the Zoom plugin's webhook server example in the anthropics/knowledge-work-plugins repository, is automatic and allows 3 retries of a failed webhook with exponential backoff, meaning a longer wait before each attempt. The first retry comes 5 minutes after the initial failure. The second follows 20 minutes after the first retry, and the third arrives 60 minutes after the second retry.